"Can't tell" and "no changes recommended" are both legitimate results of the claude-api skill's `/claude-api latency-optimize` workflow. The first is reported when the measured latency difference between a Claude API application's current setup and a change lies inside the noise, the ordinary variation among timings. The second is reported when the investigation finds nothing that should be changed. Stating these outcomes when they apply is one of the workflow's fixed ground rules.